**Anthropic PHP SDK 0.3.0**

Version 0.3.0 of the Anthropic PHP SDK (`anthropic-sdk-php`) was released on 2025-09-02. Its one breaking change was the switch to builders for `RequestOptions`. The release also added support for the `code-execution-2025-08-26` tool and exposed streams and pages in the public namespace. A newer code execution tool, `code_execution_20260120`, was added in version 0.30.0 on 2026-06-18.